**Refactoring walkthrough: delete, fix or move (Claude API prompt caching, Python SDK)**

Claude's prompt cache matches on the exact bytes of a prefix, rendered in the order tools, system, messages, up to a `cache_control` breakpoint. This recipe assistant puts four changing values inside that prefix:

```python
system = f"Trace {uuid4()}. User {user.id}. Time {datetime.now()}.\n{GUIDE}"
if user.vegetarian:
    system += VEG_RULES
tools = build_tools(user)
```

Every volatile piece has three possible fates: delete it if nothing depends on it, make it deterministic, or move it past the last breakpoint.

**Delete.** The trace ID serves the logs, not the model. Because `uuid4()` differs on each call, no two prefixes ever match, so it comes out.

**Move.** The clock value changes per request as well, and the user ID gives each person a private prefix that nobody else can reuse. Both go into the user turn. The vegetarian switch follows them, since a conditional system section produces a separate prefix for every combination of flags.

**Make deterministic.** Tools render at position 0, so a tool set that varies by user leaves nothing cacheable across users. One fixed list, sorted by name, replaces `build_tools(user)`.

```python
context = f"User {user.id}. Time {datetime.now()}. Vegetarian: {user.vegetarian}."
client.messages.create(
    model=MODEL,
    max_tokens=1024,
    tools=ALL_TOOLS_SORTED,
    system=[{"type": "text", "text": GUIDE + VEG_RULES,
             "cache_control": {"type": "ephemeral"}}],
    messages=[{"role": "user", "content": [
        {"type": "text", "text": context},
        {"type": "text", "text": question},
    ]}],
)
```

`VEG_RULES` is now always present and is worded to apply when the user turn says so. The marker on the last system block covers tools and system together, and all users in the workspace read one entry.